Every month an accounting software firm holds a customer webinar, and every month Rafael explains the same preferences to Claude from scratch before getting his drafts. He keeps a text file of instructions just for pasting.

A project in Claude Cowork suits work that repeats like this. Rafael already stores each webinar's transcript and slides in its own subfolder, such as `apr-platform-overview`, inside a parent folder named `Webinars`. Creating a project from that parent `Webinars` folder keeps three things attached: instructions, memory, and scheduled runs.

The parent folder is the one to choose because the task recurs after every webinar, and each webinar's subfolder sits inside it. For a single event, giving Claude access to one folder in the Claude desktop app is the basic setup, and Claude reads from it and writes drafts back to it.